**Q: From which date do I count the wait before deleting idle workspaces again: the backup, the failed upgrade, or the restore? Our rollback of self-hosted Claude Managed Agents ended with restoring the database.**

Count from the restore. Idle cleanup, which removes a session's `/workspace` files after a set idle time, stays off until your usual idle limit has passed since you restored the backup. With a limit of 7 days, you wait 7 days from the restore. A second condition applies independently: if the release that you returned to is 0.17.x or earlier, cleanup stays off until you upgrade again, even after those days are over. Once you're clear of both, copy the files that you want to keep first, because sessions past the limit can lose them within minutes.